**A "current stage" variable for core samples**

A geology firm's agent classifies drill-core logs in stages. The viewer keeps one `currentStage` variable and closes that stage whenever an end message arrives.

The job is a workflow run in Claude Managed Agents (beta), an execution of a program the agent wrote, and its stages are phases. Phases run one at a time, in listed order, each at most once, but the API doesn't guarantee it. IDs are safer than a single variable:

- Both `workflow_run.phase_started` and `workflow_run.phase_ended` include `workflow_run_phase_id`. Neither has the phase's name, so look it up in the `phases` of `workflow_run.created`.
- The end event's `phase_started_id` is the `id` of the start event it closes.

The viewer should store open phases by start event `id`. It must also tolerate several open phases, a phase missing from `phases`, and a listed phase that never starts, even in a completed run.